The `/pre-meeting` skill, part of Anthropic's Claude for Financial Advisors plugin, builds a prep document for a client review meeting. After two unnumbered opening parts, the Executive Summary and the Data Note, the document has eight numbered sections in a fixed order: Client Snapshot, Relationship Signals, Since We Last Met, Portfolio Review, Planning Opportunities, Proposed Agenda, Talking Points & Anticipated Questions, and Action Items (draft — confirm in meeting).